A platform engineer at a retailer hopes that upcoming work on server-pushed updates in the Model Context Protocol (MCP) will let him retire his company's message broker. He also has a small wish list of tweaks to the message that announces a changed tool list.

Neither request fits the MCP Tasks and Events Working Group. General-purpose pub/sub (publish/subscribe) infrastructure beyond what the MCP protocol requires is out of its scope, so he shouldn't plan on its output as a full broker replacement. Also out of scope are modifications to existing notification primitives such as these, when the change does not relate to proactive server-initiated delivery:

```
notifications/resources/updated
notifications/tools/list_changed
```

The exclusion is conditional, so the test for each tweak is whether it concerns servers proactively delivering updates to clients. A tweak unrelated to that falls outside this group's work.